# Worked Example: A Weather Tool from Struct to Final Answer (Go)

This example uses the tool helpers of the Anthropic Go SDK, which let a program define tools and then leave the back-and-forth with Claude to the SDK until a final response arrives. The runner belongs to the beta interface under `client.Beta.Messages`.

**Step 1: Describe the input.** `toolrunner.NewBetaToolFromJSONSchema` is the easiest and recommended constructor. It generates the tool's schema from the handler's input struct by reading `jsonschema` tags. Here `City` is required and `Units` is limited to two values.

```go
type GetWeatherInput struct {
	City  string `json:"city" jsonschema:"required,description=The city name"`
	Units string `json:"units,omitempty" jsonschema:"enum=celsius,enum=fahrenheit,description=Temperature units"`
}
```

**Step 2: Build the tool.** The arguments are a name, a description and a handler. The handler receives a context and the input struct, and it returns an `anthropic.BetaToolResultBlockParamContentUnion` with an error. Text goes in the `OfText` field. The constructor itself returns the tool and an error.

```go
weatherTool, err := toolrunner.NewBetaToolFromJSONSchema(
	"get_weather",
	"Get current weather for a city",
	func(ctx context.Context, input GetWeatherInput) (anthropic.BetaToolResultBlockParamContentUnion, error) {
		return anthropic.BetaToolResultBlockParamContentUnion{
			OfText: &anthropic.BetaTextBlockParam{
				Text: fmt.Sprintf("Weather in %s: 72°F, sunny", input.City),
			},
		}, nil
	},
)
if err != nil {
	log.Fatal(err)
}
```

**Step 3: Run the conversation.** With an SDK `client` already created, put the tool in a `[]anthropic.BetaTool` and pass it to `NewToolRunner`. The model, token limit and opening message sit in `BetaMessageNewParams`, nested inside `BetaToolRunnerParams`.

```go
tools := []anthropic.BetaTool{weatherTool}

runner := client.Beta.Messages.NewToolRunner(tools, anthropic.BetaToolRunnerParams{
	BetaMessageNewParams: anthropic.BetaMessageNewParams{
		Model:     anthropic.ModelClaudeSonnet5_6,
		MaxTokens: 1024,
		Messages: []anthropic.BetaMessageParam{
			anthropic.NewBetaUserMessage(anthropic.NewBetaTextBlock("What's the weather in Tokyo?")),
		},
	},
})

message, err := runner.RunToCompletion(context.Background())
```

`RunToCompletion` carries the entire conversation to its end in one call and hands back a message and an error.